Any of the following IDs names a model that can rebuild an agent's memory store from past sessions in Claude Managed Agents: `claude-fable-5-2`, `claude-fable-5-1`, `claude-fable-5`, `claude-opus-5-6`, `claude-opus-5-5`, `claude-opus-5`, `claude-opus-4-8`, `claude-opus-4-7`, `claude-sonnet-5-6`, `claude-sonnet-5-5`, `claude-sonnet-5`, `claude-sonnet-4-6` and `claude-haiku-5-5`. Three of them carry 4.x version numbers: Claude Opus 4.8, Claude Opus 4.7 and Claude Sonnet 4.6. In the Python SDK the ID goes in the `model` argument of `client.beta.dreams.create`, which starts a dream, a feature in research preview on the Claude API.